Last month Aisha, the communications manager at a housing charity, asked Claude for "brand guidelines." She got a tidy answer, pasted it into a document, and now pastes that document into each new conversation. Her volunteers usually forget to do the same.

The fix is to name the output differently in Claude Cowork. Asking for "brand guidelines" yields a one-time answer. Asking for "a shared skill called /on-brand" yields a reusable command. With the folder of brand files selected, Aisha can begin her prompt with "Turn the brand docs in this folder into a shared skill called /on-brand," then list what it should enforce. Once she shares the skill workspace-wide, her colleagues generate from the same brand system.